An organization on Claude Enterprise can programmatically invite and manage members, pull usage and cost analytics, read and change groups and their members, read custom roles, work with spend limits and query the Claude Enterprise Analytics API. The credential for all of this is a claude.ai key with matching scopes, created by the primary owner, and not an `sk-ant-admin` key. In current SDK releases the methods sit under `client.beta.organization`.